`setup renew-cert` issues a new server certificate for an MCP tunnel on Claude Platform (research preview), signing it with the certificate authority (CA) already stored. It makes no API calls while doing so. Three flags are available: `--output` for the destination, `--cert-duration` for the new certificate's validity period, and `--renew-before` for skipping renewal when enough validity remains.

```bash
docker compose run --rm setup renew-cert --output=dir:/path --cert-duration=2160h
```